Tickets, contacts, accounts, and support activities are the customer support records that an AI assistant can retrieve and manage through natural-language requests when it uses one particular integration on the Claude marketplace. That integration is the Zoho Desk MCP connector, whose listing names exactly these four categories as the things it can fetch and handle.